**Deleting a system folder by calling `cmd` from PowerShell**

Routing a deletion through `cmd /c` does not get around Claude Code's protection of system paths, meaning your home directory, the filesystem root, drive roots and the directories directly under those roots. With the PowerShell tool enabled on Claude Code v2.1.283 or later, a command like `cmd /c rd /s /q C:\Users` is refused by default without asking you, whichever permission mode is active, `bypassPermissions` included. It is the same system-paths case that applies to `Remove-Item`, extended to four `cmd` built-ins: `rd`, `rmdir`, `del` and `erase`.